When an agent in self-hosted Claude Managed Agents executes a shell command or works on a file, that activity happens in a sandbox that you run. The program that picks up the job from the server and carries it out in the sandbox is called a worker. Besides the sandboxes, the server and its database are also yours to run in this self-hosted setup.